`stop_reason: max_tokens` on the Claude API marks a response that ran into `max_tokens`, the cap on a single response's length. Retrying such capped attempts rarely helps. With the cap unchanged, most of the retries fail a second time. With the cap raised, the bill includes the wasted first attempt as well. For agentic work, the recommended setting is 64,000 from the start, or the 128,000 maximum when one cut-off attempt is costly.